Who starts the setup component of an MCP tunnel on Claude Platform (research preview) depends on how the tunnel was deployed. In a Helm release, the chart's hooks and CronJobs do it, and the operator depends on them. In a Compose deployment, the operator issues the command, naming either `init` for provisioning or `renew-cert` for a new server certificate. The general form is:

```bash
docker compose run --rm setup <subcommand>
```